GitHub MCP, Linear MCP, AWS MCP and Sentry MCP each have a row in the detection-pattern table of the claude-automation-recommender skill, which is part of the claude-code-setup plugin in anthropics/claude-plugins-official. The table says what to look for in a codebase before suggesting a Model Context Protocol (MCP) server. GitHub MCP follows from a GitHub remote, and Linear MCP from `.linear` or Linear references. AWS MCP follows from `@aws-sdk/*` packages, and Sentry MCP from `@sentry/*` packages.